The user CLAUDE.md and the project CLAUDE.md are two of the four locations for the guidance file that Claude Code loads at launch. The user file contains your personal preferences, and these follow you across every project on your machine. The project file is the one shared with your team, and it is checked into the repo. Claude loads both of them together, along with the managed policy and local files, and their contents stack.